**Briefing: the GetYourGuide plugin for Claude**

GetYourGuide is a plugin listed in the Claude marketplace on claude.com, at the address claude.com/marketplace/plugins/getyourguide. Its tagline is "Book Tours & Activities", and the page carries an "Add to Claude" link for adding the plugin to Claude.

*Purpose.* GetYourGuide presents the plugin as an aid to trip planning. The listing opens with the sentence "Plan your trip with ease—build your itinerary, find inspiration, and organize everything in one place." That sentence names three jobs: putting together an itinerary, finding ideas for what to do, and keeping the whole plan in a single place. According to the listing, this applies to travelers who book ahead and also to travelers who want last-minute ideas.

*Range of experiences.* The listing says that users can explore experiences across culture, food, adventure, nature and more. It describes a span that starts with iconic landmarks, for which it gives the Colosseum and the Eiffel Tower as examples, and extends to what it calls "hidden local gems". GetYourGuide says that it helps users make the most of every destination.

*Tools.* Under the heading "Tools", the marketplace page shows a single entry, `search_activities`. It is the only tool named for the GetYourGuide plugin.